"It works in my terminal and in desktop tasks, but in an ordinary claude.ai conversation my reviewer never shows up," a data engineer complained after shipping a Claude plugin to her analysts. Her plugin held an agent file and a hooks file.

The cause is surface support. Plugin agents, stored in `agents/*.md`, and plugin hooks, stored in `hooks/hooks.json`, load in Cowork (tasks in the Claude desktop app) and in Claude Code (the terminal, the IDE extensions, and the desktop app's Code tab). Chat ignores both, meaning it skips them without refusing the plugin. One exception applies: chat doesn't ignore agents and hooks in a conversation with the unified Claude experience.

Analysts who depend on the agent or hooks should use Cowork, Claude Code, or such a conversation.